**The command working-directory check in Claude Code**

The working-directory check applies while a Claude Code session is isolated in a git worktree, a separate working directory with its own files and branch. It blocks a Bash, PowerShell or Monitor command in two situations: the command's working directory resolves to the main checkout, or Claude Code can't verify that the working directory stays outside the main checkout. PowerShell commands receive only this check from worktree isolation, whereas Bash and Monitor commands are also examined for git redirects.